Samir's command-line helper prints every object that the TypeScript Agent SDK returns, so his terminal fills with nested structures when he only wants Claude's words.

Each item he receives is an `SDKMessage`. Human-readable output sits in messages whose `type` is `"assistant"`, inside the content blocks of type `"text"`. A small helper checks the message type, keeps the text blocks, and joins them:

```typescript
import { type SDKMessage } from "@anthropic-ai/claude-agent-sdk";

function getAssistantText(msg: SDKMessage): string | null {
  if (msg.type !== "assistant") return null;
  return msg.message.content
    .filter((block) => block.type === "text")
    .map((block) => block.text)
    .join("");
}
```

Samir calls it on each message in his `for await` loop and logs the result when it is not empty. The pattern applies to messages from `query()`, and equally to `session.stream()` in the V2 session API, which exists only through Agent SDK 0.2.x and was removed in 0.3.142.